**Is `claude-haiku-4-5-20251001` too old for schema-constrained JSON?**

*I was told the feature starts with the 5 generation.*

That's mistaken. Six Claude 4-series model IDs support structured outputs, the feature that makes Claude's output follow your JSON schema, and yours is among them:

- `claude-haiku-4-5-20251001`
- `claude-sonnet-4-6`
- `claude-opus-4-5-20251101`
- `claude-opus-4-6`
- `claude-opus-4-7`
- `claude-opus-4-8`

Support doesn't mean identical behavior across generations. Some rules and limits differ on Claude 5.5 and earlier models, a group that includes these 4-series IDs, so check the rules for those models when you design the schema.